**Q: I do most of my work in WSL on a Windows PC. How do I get Claude Science to run code there, and what are my options if it won't connect?**

To connect Windows Subsystem for Linux (WSL) as your own compute for Claude Science (beta), run the **Add compute** command in the Ubuntu terminal. Leave that terminal open after the command runs.

If the connection doesn't work that way, connect over SSH instead. For smaller jobs there's another option: use the virtual machine on your PC. Should the terminal show a line that needs `sudo` and you don't have it, ask the machine's admin to run that line, then run **Add compute** again.